`group_member_addition_failed` is the Compliance API activity type for a failed request to add members to a group. The failure does not guarantee that the group stayed unchanged, because some of the requested members may have been added before it occurred. The type can be selected in the activity feed with the `activity_types[]` filter:

```
GET /v1/compliance/activities?activity_types[]=group_member_addition_failed
```